Darnell, a hobbyist naming his open-source command-line tool, asked an agent for name ideas and saved a branched copy of that chat. Now he wants one follow-up answer from the copy, printed in his terminal, and is unsure what to write.

With the Claude Agent SDK for Python (`claude-agent-sdk` v0.1.51 or later), the copy is a fork made by `fork_session()`. He resumes it by setting `resume=fork.session_id` in `ClaudeAgentOptions`, iterating over `query()`, and reading `msg.result` when a `ResultMessage` arrives:

```python
MODEL = "claude-haiku-5-5"

resume_opts = ClaudeAgentOptions(
    model=MODEL,
    cwd=DEMO_DIR,
    max_turns=1,
    allowed_tools=[],
    setting_sources=[],
    permission_mode="default",
    resume=fork.session_id,
)

async for msg in query(
    prompt="Those were okay. Give me three more names, but punnier.",
    options=resume_opts,
):
    if isinstance(msg, ResultMessage):
        print(msg.result)
```

`DEMO_DIR` is the project directory that holds his sessions, the same one passed to `fork_session()`. The agent loads the forked history first, so the prompt can refer back to the earlier names.